**Microsoft 365 connector for Claude: authentication checklist**

For work and school accounts, Claude's Microsoft 365 connector depends on four things that an admin should check when a member can't authenticate:

1. The account belongs to a Microsoft Entra tenant and isn't a personal Microsoft account.
2. The member's Microsoft 365 license is active.
3. Admin consent has been granted, either through Claude or by manual setup in Microsoft Entra ID.
4. No Conditional Access policy in the tenant is blocking the connection.